An MBA student preparing a case presentation types "Analyze Microsoft" into Claude and hopes for something he can put on a slide. A request this vague could set off retrieval of hundreds of data points spanning multiple years, which makes the relevant insights hard to spot. Claude also can't tell whether he is after valuation metrics, operational performance or competitive positioning.

The better prompt for financial analysis with Claude spells out the data source, the ticker, the exact metrics, the time period and the calculation:

```
Using Daloopa, retrieve Microsoft's (MSFT) revenue, operating margin, and free cash flow for Q1 2023 through Q4 2024, then calculate year-over-year growth rates
```

Daloopa is the integration focused on SEC filings and fundamentals. With this wording, Claude knows precisely which figures to pull and how to process them.